A team lead at an online-course platform finds that an attestation is gone from a control and wants to learn whether a written note went with it. She turns to the Activity Feed, expecting the entry to list what was lost.

The feed answers only part of her question. When a member clears an attestation on the Security posture page in claude.ai, the Activity Feed records the clear. The activity does not indicate that the clear deleted a comment.

She should not read that absence as proof that no comment existed. Clearing an attestation deletes its comment, including a comment that the member could not see, and the deletion cannot be undone. A recorded clear means that any comment saved with the attestation is gone, even though the activity does not indicate it.